**How to Plan a Slack Search with the slack-search Skill**

The slack-search skill, in the partner-built Slack plugin of the anthropics/knowledge-work-plugins repository, lays out a method for searching Slack. These steps follow it.

**1. Pick a search mode.** If the exact keywords are unknown and the search is fuzzy or conceptual, ask a natural language question, such as "What is the deadline for project X?" If the goal is specific, exact content, use a keyword search, such as `project X deadline`.

**2. Start broad.** The first query should be a simple keyword or a natural language question, before any filters are added.

**3. Adjust to the number of results.** Too many results call for filters: `in:`, `from:` or a date range. Too few call for the reverse, which is to remove filters and try synonyms or related terms.

**4. Run more than one search.** The skill says not to rely on a single search. A complex question is broken into smaller ones: the topic first, then the contributions of specific people, then specific channels.

**5. Use user filters for the people step.** The skill lists three:

- `from:<@U123456>` returns messages from a specific user by ID (the ID here is a placeholder).
- `from:username` returns messages from a user by Slack username.
- `to:me` returns messages sent directly to you.

For the deadline question, the sequence could begin with `project X deadline` and continue with `project X deadline from:<@U123456>` to see what one person said about it.